# What lasts and what expires in a local self-hosted Managed Agents setup

The pieces of the self-hosted Claude Managed Agents Compose stack, which is meant for development, have different lifetimes.

**The agent definition is a file on disk.** In `quickstart-agent.md`, the frontmatter holds the name, model and tools, and the body holds the instruction. This definition grants the built-in tools and lets the agent run them with no approval prompt.

```markdown
---
name: Quickstart agent
model: claude-opus-5-6
tools:
  - type: agent_toolset_20260401
---

You are a helpful assistant.
```

**A sandbox container lasts about a minute past its turn.** Tool calls run in this container, not on your machine. To confirm that, ask the agent to run `hostname` with the bash tool, and the answer starts with `cma-sandbox-`. The command `docker ps --filter label=cma-server.sandbox` shows the matching container. Roughly sixty seconds after the turn ends, the container exits, and the session's next message brings up a new one. If the list is empty, request `hostname` again and run the listing while the agent answers.

**An `export` lasts for one terminal.** Restarting the stack with the release's mock sign-in provider, which lets you try the console, uses these commands in the terminal kept for `docker compose`:

```bash
export COMPOSE_FILE=docker-compose.yml:docker-compose.oidc.yml
docker compose up --build -d
```

Any new terminal that you open for `docker compose` needs the first line again. Port 8080 must be free, and the provider is for throwaway data only, since it gives an administrator's token to anyone who reaches it.